**Interleaved thinking extends reasoning past the opening**

Interleaved thinking applies when Claude uses tools on Claude Platform. Thinking is the reasoning Claude does before it writes an answer, and with tools in play it isn't confined to the start of the response. A model that supports thinking, such as Claude Opus 5.6, can also think after each tool result. The material it reasons over at those points is the same as always: the developer's prompt, the tool results, and its training.